**Surely Anthropic sets one request size cap that Amazon Bedrock and Google have to follow for Claude?**

No. The partner-operated platforms have their own request size limits, separate from those of the first-party Claude API. Amazon Bedrock limits requests to 20 MB, and Claude Models on Google Cloud (Google managed) limits them to 30 MB. Both are far below the 128 MB that the first-party API accepts for Messages and Token Counting. The 30 MB figure belongs to the Google managed offering only, because Claude Models on Google Cloud (Anthropic managed) is a different, Anthropic-operated platform. Check your platform's own documentation for the current values before sizing your payloads.